**`tier()` in the Claude Code test kit**

`tier` is a function exported by `claude-code/testing`, the TypeScript test library that `claude plugin test` uses for Claude Code mods (plugin code whose hooks handle events). Call it once, at the top of the test file. Its argument is `prepend`, `append`, or `builtin`, and it sets the place the mod under test takes in the order mods run in. Import it together with `expect` and `test`:

```typescript
import { expect, test, tier } from 'claude-code/testing'

tier('prepend')
```